**Revoking a Claude Tag pairing**

Revoking a pairing ends the link between a Slack workspace and a Claude organization in Claude Tag. An Owner in the paired organization can do it so the workspace can be paired to a different organization. The action is destructive: it deletes the workspace's Claude data, including its memory, channel configurations, sessions, and the routines set up in its channels. The deletion can't be undone.